**Handing hostname resolution to the proxy in Claude Code**

Some networks are arranged so that the proxy, rather than the caller, should turn hostnames into addresses through DNS. Claude Code supports this as an opt-in, enabled by assigning `1` to the environment variable `CLAUDE_CODE_PROXY_RESOLVES_HOSTS`. Where an embedding host platform manages model provider routing and has set `CLAUDE_CODE_PROVIDER_MANAGED_BY_HOST`, the assignment has to be made in the environment of whichever process launches Claude Code.